**Is the Helm certificate check different depending on who made the tunnel's CA? I maintain one tunnel of each kind.**

The check is the same for both kinds of Claude Enterprise MCP tunnel, and only the origin of `ca.crt` differs:

```bash
kubectl -n mcp-tunnel get secret mcp-tunnel -o jsonpath='{.data.tls\.crt}' | base64 -d |
  openssl verify -no-CApath -no-CAstore -CAfile ca.crt &&
  kubectl -n mcp-tunnel rollout restart deployment/mcp-tunnel &&
  kubectl -n mcp-tunnel rollout status deployment/mcp-tunnel
```

With your own certificate authority (CA), run it from the directory holding the new `ca.crt` that you created. With a CA that setup created, first extract the file from the Secret, which overwrites any `ca.crt` in the current directory:

```bash
kubectl -n mcp-tunnel get secret mcp-tunnel -o jsonpath='{.data.ca\.crt}' | base64 -d > ca.crt
```

If the check doesn't print `OK`, revoke nothing.